**Doesn't our custom collector get the complete output of every Office agents tool call?**

*I was told nothing is redacted, so I assumed the tool results in our OpenTelemetry traces are whole. Some of them seem to stop mid-value.*

No attributes are redacted or filtered, but long values are cut. On the Office agents `agent.tool_execution` span, `tool.input` and `tool.output` hold the serialized input and output of the tool call, each limited to the first 4000 characters. Both carry user-generated content.

To detect a shortened result, check `tool.output_chars`, which reports the full length of the output in characters. A value of 9000, for instance, means `tool.output` holds only the opening 4000. Custom collectors are offered to Claude Enterprise organizations and direct-provider deployments (Amazon Bedrock, Google Vertex AI, gateway).